While drafting a new module, a freelance DevOps contractor wants only a handful of a role's permission rows so that he can look at their shape, and he wonders how to avoid pulling the whole list. In the Anthropic Terraform provider (public beta), the `anthropic_rbac_role_permissions` data source accepts an optional number argument, `max_items`, which is the maximum number of items to fetch.

```hcl
data "anthropic_rbac_role_permissions" "sample" {
  rbac_role_id = var.rbac_role_id
  max_items    = 5
}
```

When `max_items` is left unset, or set to 0, all items are fetched, so a value of 0 does not mean an empty result. Once the contractor needs the role's complete list of permissions, he can delete the line or change the number to 0.